**Design note: how Anthropic Interviewer responses become research**

*Scope: Anthropic Interviewer, a research survey tool on consumer products such as Claude Free, Pro, and Max, for sessions completed on or after September 29, 2026.*

An interview captures what a person says. Anthropic may analyze those responses alongside two other kinds of material, each for a stated reason.

**Alongside usage.** To understand how the perspectives people share relate to the ways people use Claude, Anthropic may combine a participant's interview responses with summaries of that participant's Claude usage data. The summaries are aggregated and privacy-preserving. The analysis relies on automated techniques that group related responses together.

**Alongside other interviews.** A single session shows a view at one moment. When a person takes part in more than one Anthropic Interviewer study, Anthropic may analyze that person's responses together to understand how perspectives change over time.

More generally, a participant's responses and account information may be used for research and improvements.

Results may leave Anthropic in two forms, with different conditions:

| Output | Form | Condition |
|---|---|---|
| Research summaries | Aggregated or de-identified | Anthropic may publish and share them |
| A participant's responses | De-identified | Anthropic may publish and share them, consistent with the choices the participant made during the session, where applicable |

Each of these activities is something Anthropic may do. A participant should not assume that a given interview will be paired with usage summaries, compared with another study, or published, and should not assume that it will be left out of those activities either.